Claude Managed Agents (beta) rejects a session whose overrides would remove something another setting still relies on. Skills need the `read` tool, so a session that ends up with skills cannot have its tool list emptied. An `mcp_toolset` entry refers to one of the agent's MCP servers, so a session whose tools still include such an entry cannot have its server list emptied. Either conflict yields a 400 error. What counts is the effective configuration, including inherited values, and the fields involved are `tools` and `mcp_servers` of `agent_with_overrides`.